A gardening-advice program in Go already receives Claude's answer as a series of events, but it dumps each one whole, so hobbyists see struct contents where pruning tips should be. Only the words are wanted.

The Claude API Go SDK exposes streamed text through two nested type switches. The outer one runs on `event.AsAny().(type)` and matches `anthropic.ContentBlockDeltaEvent`, an event carrying a delta, meaning an incremental piece of content. The inner one runs on `eventVariant.Delta.AsAny().(type)` and matches `anthropic.TextDelta`, whose `Text` field holds the string to print.

```go
stream := client.Messages.NewStreaming(ctx, params)
defer stream.Close()

for stream.Next() {
    event := stream.Current()
    switch eventVariant := event.AsAny().(type) {
    case anthropic.ContentBlockDeltaEvent:
        switch deltaVariant := eventVariant.Delta.AsAny().(type) {
        case anthropic.TextDelta:
            fmt.Print(deltaVariant.Text)
        }
    }
}
if err := stream.Err(); err != nil {
    log.Fatal(err)
}
```

Events and deltas of other types match neither case, so nothing is printed for them.